Every one of a furniture-assembly app's 15,000 translation requests begins with the same long glossary and style guide. The developer turned on prompt caching, which lets requests reuse shared context, but the share of requests that hit the cache in the overnight job is disappointing.

Timing is a likely cause. The job runs on the Message Batches API, which processes Messages requests asynchronously, and batches can take longer than 5 minutes to process. For batches whose requests share context, the 1-hour cache duration with prompt caching is the option to consider, because it can give better cache hit rates. The developer should apply that duration to the cached glossary and style guide. Pre-warming the cache inside the batch is not an alternative, since `max_tokens: 0` returns a validation error in batch requests.